**When an MCP App view shows the iframe and when it shows only a fallback**

An MCP App that embeds a website in Claude should have a fallback visible in every case, for example a button that sends `ui/open-link`. What varies is whether the `<iframe>` is loaded beside it. The view loads the frame when Claude's allowed origins cover the site, which must also permit Claude to frame it. It also loads the frame when no list arrives, because absence means only that Claude hasn't reported. With an empty list, or one that excludes the origin, the view displays the fallback. The list comes from `app.getHostCapabilities()?.sandbox?.csp?.frameDomains`.